**Q: I'm new to encryption setups. If I turn on customer-managed keys with Anthropic, does my key encrypt every stored record directly?**

No. Customer-managed encryption keys (CMEK) add a layer above the keys that touch your data. Anthropic encrypts your stored data with its data keys, and your key encrypts those data keys. Encrypting a key with another key is called wrapping, and the two-layer design is called envelope encryption.

Your key management service (KMS) does the wrapping work. When Anthropic needs to write or read stored data, it asks your KMS to wrap or unwrap a data key. The data keys are what actually encrypt and decrypt the stored content.